**Does an environment disappear when its last session ends?**

*Claude Managed Agents, Python SDK. If it doesn't, how do I get rid of it?*

It stays. An environment, the sandbox configuration that sessions reference by ID, persists until you archive or delete it. Archiving makes it read-only and stops it from accepting new sessions. Four calls in the beta namespace cover management:

```python
environments = client.beta.environments.list()
env = client.beta.environments.retrieve(environment.id)
client.beta.environments.archive(environment.id)
client.beta.environments.delete(environment.id)
```

Call `list()` to see the environments that exist and `retrieve()` to inspect one by its ID. Then choose `archive()` to close it to new sessions or `delete()` to remove it. Managed Agents is in beta and requires the `managed-agents-2026-04-01` header.